**Replacing the colour-coded spreadsheet**

A recruiter at a logistics firm pastes each interviewer's ratings into a spreadsheet, lists the job's criteria down the side, and shades cells by hand wherever people disagree. It works, but she rebuilds it for every candidate.

The Human Resources plugin for Claude Cowork gives her something ready to begin with. It ships with recruiting skills, including `/recruiting-pipeline`, which tracks and manages recruiting pipeline stages. These skills are already structured to compare interview scorecards against a rubric (the role's list of competencies) and to surface agreement and splits. She adds the plugin, keeps the scorecards and rubric in the folder Cowork is pointed at, and runs `/recruiting-pipeline`. The skill is a starting point, so she can edit it with her own feedback. Where an admin manages plugins, it may not be available yet.